Priya runs a three-person bookkeeping practice and also advises a small bakery chain on its finances. She wants to know whether the Claude marketplace has anything aimed at people who keep books for a living, and whether it also has her clients in mind.

Jaz Accounting is a plugin in the Claude marketplace, listed at claude.com/marketplace/plugins/jaz-accounting under the tagline "Fastest way to manage money". Its listing names three audiences: it says the plugin is built for accountants, finance teams, and the businesses they serve. Priya fits the first group, and the bakery chain fits the third. The listing page has an "Add to Claude" link, which opens in a new tab.